**Q: I'm pretty new to Docker and a bit nervous about this. If my Claude Code self-hosted runner can't start, won't `restart: always` in the Compose file relaunch it over and over as fast as it can?**

It will keep relaunching, but not in a tight loop. When a container keeps exiting, Docker waits longer before each successive restart, up to a ceiling. A runner that fails at startup under the Compose recipe's `restart: always` policy is therefore retried at growing intervals until the delay reaches that ceiling.

The delay only paces the restarts, so you still need to find out why the runner exits. Keep in mind that this Compose recipe is intended for evaluating self-hosted environments, a public beta on Team and Enterprise plans, because each restart reuses the same container filesystem.